Multiple tools, parallel calls and tool errors are the three things that the finished calendar agent in Anthropic's "Build a tool-using agent" tutorial handles, and they are the reason it counts as production-shaped. Multiple tools means Claude can be offered both `create_calendar_event` and `list_calendar_events`. Parallel calls means one Claude API response may hold several `tool_use` blocks (tool requests), each needing a result. Handling errors means a failed tool is reported with `is_error: true` while the program keeps running. The tutorial's opening hardcoded call does none of these.